**HTTP 404 after changing the model list**

Aisha, who manages desktop software for a publishing house, adds a model to the configuration. Messages to it fail, and **View details** shows HTTP 404. Her deployment is Claude Desktop on 3P connected to Claude Models on Google Cloud (Anthropic managed), the Claude API that Anthropic runs and Google Cloud bills.

A 404 here has two kinds of checks. The first covers identifiers: the Google Cloud project ID, the Claude workspace ID and the model ID must all be right. A full model ID looks like `claude-sonnet-5-5`, and the workspace ID appears in the Claude Console under **Settings > Workspaces**.

The second covers access: her organization must have access to that model. Aisha verifies the three IDs, then confirms that the publishing house has access to the model she added.